**My script got a 503 while updating the default Claude Code managed settings. So the write failed and nothing changed, correct?**

Not necessarily. When a write to `POST /v1/organizations/claude_code/managed_settings/rbac_group_default` comes back with `503`, the change may have applied anyway, so don't treat that status as proof that the old settings are still in place.

Retrying the write is safe, so your script can send the same request again. Keep the retry complete: the same `settings` body, the organization-level Admin API key with the `write:claude_code_managed_settings` scope, and the header `anthropic-beta: ce-claude-code-managed-settings-2026-10-06`. This endpoint is part of the Claude Code Managed Settings API, which is in beta for Claude Enterprise organizations only.